**Briefing: PwC's Claude Code training and rollout**

*The firm.* PricewaterhouseCoopers (PwC) is a global professional services firm that provides audit, tax and consulting services to businesses and organizations worldwide. When Anthropic published its customer Q&A with PwC, it said the two companies had recently announced an expanded alliance, one that covers both client work and the firm itself.

*The person.* The Q&A was with Ussama Baggili, a PwC partner who leads the firm's legacy and mainframe modernization practice, the work of dealing with old systems that clients still run. Baggili built systemized workflows in Claude Code. Those workflows spread beyond his own practice and grew into a firm-wide training initiative.

*The first large session.* PwC trained 400 leaders and consultants on Claude Code in one session of about an hour. Participants were building apps in under an hour.

*The wider rollout.* At the time of the Q&A, Anthropic reported that a training rollout for 30,000 people was underway across PwC.

*The main efficiency claim.* Baggili said that legacy code analysis engagements that used to run six weeks took about two and a half days with Claude Code. He attributed the difference to discovery, the stage in which consultants learn how a client's system works. Discovery had required significant effort in collecting and manually reviewing documentation, interviewing stakeholders, reviewing findings, iterating on interim deliverables and shaping the recommendation. In his account, the agent can perform the majority of those activities. The figure is Baggili's own, given in the interview, and he said the result had made PwC very credible with clients.